`"defer"` is a permission decision for `PreToolUse` hooks in Claude Code, added in version 2.1.89 (April 1, 2026). It lets a headless session pause at a tool call. The session is picked up again with `-p --resume`, and at that point the hook re-evaluates the call.

```
claude -p --resume
```